The slash-commands example in the Zoom plugin's team-chat skill describes how slash commands work for Zoom Team Chat under the Chatbot API. The Zoom plugin is a partner-built Claude plugin for planning, building and debugging Zoom integrations, kept in Anthropic's knowledge-work-plugins GitHub repository. According to the example, a slash command is configured on the Zoom Marketplace app, and running it triggers a webhook event. The file is `partner-built/zoom-plugin/skills/team-chat/examples/slash-commands.md`.